**Q: Hugging Face listing, Claude marketplace. Full tool list, exact names?**

The Hugging Face listing in the Claude marketplace (claude.com/marketplace/plugins/hugging-face), which provides access to Hugging Face Hub information and Gradio AI applications, names ten tools. In the order shown on the page, they are:

```
hf_whoami
space_search
model_search
model_details
paper_search
dataset_search
dataset_details
hf_doc_search
gr1_flux1_schnell_infer
gr2_0_abidlabs_easyghiblis_ndition_generate_image
```

Two of the names start with `hf_` (`hf_whoami` and `hf_doc_search`), and the last two start with `gr1_` and `gr2_`. The tenth name is spelled `gr2_0_abidlabs_easyghiblis_ndition_generate_image`, with "ndition" written exactly that way.